Multiple imputation, as Anthropic's clinical-trial-protocol skill (anthropics/healthcare repository) describes it in Section 9.4.10, uses MICE (multiple imputation by chained equations) or a similar method. It creates 20-50 imputations, combines them via Rubin's rules, and rests on a missing-at-random (MAR) assumption. The skill also addresses LOCF (last observation carried forward), calling it "Generally NOT recommended unless field standard" and noting that it assumes no change after dropout.